**`${...}` references in Claude Code plugin hook commands**

A `${...}` path variable reference, such as `${CLAUDE_PLUGIN_ROOT}`, resolves anywhere in the `command` and `args` fields of a hook that a Claude Code plugin defines. Inline substitution is one of two routes. The hook process also gets four kinds of variable in its environment: `CLAUDE_PLUGIN_ROOT` (the absolute path of the plugin's installed version), `CLAUDE_PLUGIN_DATA` (the plugin's data directory, kept across updates), `CLAUDE_PROJECT_DIR` (the project root), and `CLAUDE_PLUGIN_OPTION_<KEY>` (the value of a `userConfig` option, with the key uppercased).